The `ip-clause-review` skill in Anthropic's claude-for-legal `ip-legal` plugin specifies what to examine in licenses, warranties and indemnities. License grants are reviewed for scope, exclusivity, territory, field of use, sublicensability, term, termination triggers, and royalty or fee structure. IP warranties are reviewed for non-infringement of third-party rights, authority to grant, and original work. IP indemnities are reviewed for scope, cap, procedure and exclusions, with user modifications, combinations and unauthorized use named as the exclusions.